When a new booking arrives in SavvyCal, Chili Piper or Calendly, several follow-on steps can be handled through Zapier. The deal in the CRM, the team's customer relationship management system, is created or updated. An owner is assigned, an alert goes to Slack, and the rep is prepared with context about the account. Within the Zapier for Sales plugin for Claude, these steps belong to the component named meeting-booked.